Mei is a product manager for a fitness studio's iOS app, and her designer has finished a branded screen for live classes held over Zoom. The developers have not yet got members into a class reliably. She asks whether to build the branded screen now or later.

Later, according to the Meeting SDK iOS preflight runbook in the Zoom plugin for Claude. Under its first check, on the integration surface, it advises: "Choose default/full UI first, then move to custom UI after stable join/start."

The condition for switching is that joining and starting a meeting are stable. Mei's team would therefore get classes running with the Meeting SDK's default, full interface, confirm that join and start work dependably, and only then begin on the designer's custom interface.